**Logging readable agent output in TypeScript**

A console log limited to reasoning, tool names and the outcome comes from a few checks inside the `for await` loop over `query` in the TypeScript Claude Agent SDK. `"text" in block` picks out reasoning and `"name" in block` picks out a tool call, across the blocks of `message.message.content`. The outcome is `message.subtype`. The field that selects the branch is `message.type`, with the value `"assistant"` or `"result"`.

```typescript
if (message.type === "assistant" && message.message?.content) {
  for (const block of message.message.content) {
    if ("text" in block) console.log(block.text);
    else if ("name" in block) console.log(`Tool: ${block.name}`);
  }
} else if (message.type === "result") {
  console.log(`Done: ${message.subtype}`);
}
```